**Q: My logs are full of Claude Tag API IDs like `btgt_...` and `apr_...`. How do I tell what each one refers to?**

Read the prefix. Each kind of ID that the Claude Tag API (beta, Claude Enterprise only) issues starts with its own:

| Prefix | Resource | Path placeholder |
| --- | --- | --- |
| `slch_` | Channel | |
| `slws_` | Slack workspace | |
| `capp_` | Bundle | `{bundle_id}` |
| `btgt_` | Bundle target | `{target_id}` |
| `apc_` | Bundle credential | `{credential_id}` |
| `apr_` | Domain entry | `{domain_id}` |

All six appear as `id` on their resource. The `slch_` and `slws_` values also show up in request bodies and responses as `slack_channel_id` and `slack_workspace_id`. Your two examples are a Bundle target and a domain entry.